**How detailed should a grading rubric be compared with the task?**

I always thought a rubric should restate the task so that nothing conflicts. Is that right for Outcomes in Claude Managed Agents?

The rubric should be more specific than the task. In Outcomes (beta), the task description goes to the writer agent and the rubric goes to the grader agent, which needs criteria it can check.

The Claude Cookbook example, a brief on public DC fast-charging economics, shows the gap. Its task says only "Named-operator economics." Its rubric requires the GAAP net income or net loss from a specific public charging operator's most recent 10-K or 10-Q. The citation must be the SEC filing itself on sec.gov, not a press release, earnings-call recap or news article. Added detail is fine, but the two must still agree on the artifact's location and format.